**Resume** and **Start a new conversation** are the choices in Claude Code's "Resume this conversation?" dialog, which can appear on Pro, Max, and Ultra plans and estimates the share of your 5-hour usage limit that the saved conversation would use. **Resume** keeps you working in the saved conversation. **Start a new conversation** suits work that doesn't need it, and the estimate doesn't apply to your first message there. Run `/resume` at the prompt to reopen the saved conversation later. If the option says that Claude can look up this conversation, you can still refer to earlier work in the new one.